**Removing `managed-settings.json` so console settings apply**

`managed-settings.json` and its drop-in files, the MDM profile, or the registry policy for Claude Code come off developers' computers so that Enterprise Admin Console settings can apply. Administrators begin with the pilot developers' computers and leave the Claude Desktop configuration profile in place. Computers with no Claude Code managed settings need no removal. The sign-in instructions should go out straight away, because until a developer signs in, neither the old file nor the console settings apply on that computer.